**Separate install folder and timeout for Claude Code plugin dependencies**

The separate install folder is where Claude Code runs npm or Bun for a plugin's automatic dependency install. It holds only a copy of the checked dependency list, so the package manager doesn't read the plugin's `.npmrc`, `.env`, or `bunfig.toml`. When the install succeeds, Claude Code moves the resulting `node_modules` into the plugin. A 60-second timeout also applies: an install that runs longer is stopped and treated as failed.